`MessageListResponse` is an object defined in the Messages reference of the Claude Compliance API, the page that also documents the "Get chat messages" endpoint (`GET /v1/compliance/apps/chats/{claude_chat_id}/messages`). Although its name contains the word "List", the object is described as a single message in a chat conversation, so one instance stands for one message.